Halfway through a long task, an operator might replace an agent's secret, archive or delete the credential, or enable body substitution through `injection_location`, which scopes where an environment variable secret goes in a request. None of these changes requires restarting the session in Claude Managed Agents (beta). A changed injection location takes effect like a rotated secret and governs the outbound requests that follow. The mechanism behind this is credential re-resolution, which runs periodically during a session and over the vault's lifecycle.